Step 3 of the competitive-analysis skill in Anthropic's anthropics/financial-services repository is the target company profile. It is a two-column table of metric and value with seven rows: revenue, growth, gross margin, profitability, customers, retention and market share. A company with several segments gets a second table, with a note on corporate costs if applicable. That breakdown uses these columns, where YoY means year over year:

```
| Segment | Revenue | Rev YoY | Rev % | EBITDA | EBITDA YoY | Margin |
```